# Design note: acceptance checks for a Kubernetes runner fleet

This note records how to accept Claude Code self-hosted runners in the `claude-runners` namespace once they point at a self-hosted Agent Proxy, a public beta feature.

**Outbound paths.** The runner egress rule limits what runners reach, and the Bash script `egress-check.sh` probes it. The test pod is called `egress-check` and is built from the runner's pod template. Its command becomes `["sleep", "3600"]`, and the arguments, probes, secret and init container are left out. It carries the `direct-api` label if direct API access was opened. The script's `NODE` value describes the pod's node, so it is set after the pod is running. This run follows a control run outside the rule.

```bash
kubectl -n claude-runners exec -i egress-check -- bash -s < egress-check.sh
```

**Inbound paths.** A running runner's `/healthz` must first answer on loopback. A request to it from a pod or machine that the setup's network table doesn't allow must then fail.

**Registration.** For runners that don't register directly, repeated `Poll failed` log entries with a connection error that doesn't name the proxy fail the token check. The response is to update every copy of the proxy, confirm that no device strips headers or query parameters, and replace the runner. The Anthropic account team is the next contact if that doesn't help.

**Proxy outage.** This check goes last, only while no other runner uses the proxy, and is skipped where `SELF_HOSTED_RUNNER_SKIP_AGENT_PROXY_CHECK=1` is set. With the proxy stopped, a new pod fails at its init container first. Acceptance means the session doesn't start and this command shows `Init:Error` or `Init:CrashLoopBackOff`, after which the proxy is started again:

```bash
kubectl -n claude-runners get pods
```